**The `env` key in `~/.claude/settings.json` (Claude Desktop local sessions)**

The `env` key in your `~/.claude/settings.json` file sets an environment variable for every local session in the Code tab of Claude Desktop. A local session is one where Claude Code runs on your own machine. There is an exception: when the variable is already present in the environment that Desktop starts the session with, Claude Code ignores the value from `env`.